**Our two clusters run different Argo CD releases, one older than 3.1 and one newer. Does the same pinning work for the Claude Enterprise MCP tunnel chart on both?**

No, each needs its own method. On Argo CD 3.1 or later, use the `oci://` source and keep the verified chart digest in `targetRevision`:

```yaml
source:
  repoURL: oci://us-docker.pkg.dev/anthropic-public-registry/charts/tunnel
  path: .
  targetRevision: <chart-digest>
```

A version in that field makes Argo CD deploy whichever chart the registry serves.

Before 3.1, the source uses a `chart` field, which accepts only a version. To pin the chart there, copy the verified chart to a registry that you control and that has immutable tags, then set the exact version.